Some tool failures never reach Claude in the Python client from the 2026-07-28 Model Context Protocol (MCP) client tutorial. Failed tools and rejected calls go back to the model for another try, but a result whose shape disagrees with the tool's output schema stops the query and is printed for the person at the prompt by the chat loop's handler below. The cause is that the error raised in this case is not an `MCPError`. It comes from the schema validation performed by `call_tool` in Python MCP SDK 2.4.0 or higher.

```python
except Exception as e:
    del self.messages[history_length:]
    print(f"\nError: {str(e)}")
```